Email Campaigns - Automations.app, a Claude marketplace plugin of agent skills for Poptin email campaigns, names six preparation tasks in its listing. According to that listing, it covers connecting to Poptin with OAuth, drafting newsletters and promotions, and working from saved templates or importing custom HTML. On the audience side, the listing says it covers previewing eligible subscribers, building reusable segments, and managing contact properties.